Interactive learners can begin studying prompt engineering fundamentals through a tutorial full of examples. One caution applies: the material targets Claude 3 models, so the Claude documentation page "Prompting best practices" takes precedence wherever the two disagree. The resource is Anthropic's GitHub prompting tutorial, hosted at https://github.com/anthropics/prompt-eng-interactive-tutorial.